**I'm writing my own HTTP client for chat file downloads. What does the response look like on the wire?**

The file content endpoint of the Claude Enterprise Compliance API sends a chunked binary stream, and `Transfer-Encoding: chunked` is always set. Handle three more headers:

- `Content-Disposition: attachment; filename*=utf-8''<percent-encoded filename>` gives the file name in RFC 5987 extended form. Every name uses this form, including plain ASCII ones.
- `Content-MD5` is the MD5 digest of the served bytes, base64-encoded as RFC 1864 specifies.
- `Content-Type` is the MIME type recorded for the stored content. When claude.ai stored a document as extracted text, this header can still name the original document format, so determine the format from the bytes.